When a Claude Code plugin's saved options or secrets may not have been deleted, the user is warned and told what to do next; version 2.1.346 added this to `/plugin` and `claude plugin uninstall`. Plugin authors got a separate change in that version. Files in a plugin's `bin/` folder stopped causing a `--strict` failure, because they are now a note instead of a warning in `claude plugin validate`.